An operations manager is asked to approve an extra Claude call in her company's incident-report search. Before agreeing, she wants one concrete before-and-after case showing that the result order actually changes.

The Claude Academy course on Claude with Google Cloud's Vertex AI has one. The technique is re-ranking, where the merged results of a vector and BM25 keyword search go to Claude to be reordered by relevance. The test query was "what did the eng team do with INC-2023-Q4-011?". Without re-ranking, the Cybersecurity section came first. With re-ranking added, the Software Engineering section appeared first, ahead of the Cybersecurity section. In that example, Claude identified that the user was asking specifically about the engineering team's involvement with the incident. Her developers can run the same kind of comparison, searching their own troublesome questions with and without the re-ranking step.